Does a requirement for a StoreConnect storefront call for Apex? That decision, together with the use of supported records and automation, belongs to the Salesforce-side work that surrounds a storefront, where Apex owned by the customer is one pattern among others. In the StoreConnect Agent Skills plugin on the Claude marketplace, the skill that covers this ground is `storeconnect-apex-integration`.